# Administrator questions: access and credentials for Claude Desktop on 3P on Google Cloud

These answers cover Claude Desktop on 3P when it uses Claude models on Google Cloud's Agent Platform (formerly Vertex AI).

**Which role lets the app call a model, and who receives it?**
Grant **Vertex AI User** (`roles/aiplatform.user`) on the project's IAM page. With a service-account key file, the service account receives it. With in-app Google sign-in, the Google group containing your users receives it.

**Can a narrower custom role replace Vertex AI User?**
Yes, provided that it includes `aiplatform.endpoints.predict` at minimum.

**Our staff have Google Workspace accounts. What has to be installed on their devices?**
In-app Google sign-in (`inferenceVertexOAuth*` keys) has no per-device prerequisite. It serves users with Google Workspace or Cloud Identity accounts, who sign in with Google inside the app and appear individually in Cloud Audit Logs.

**Does our Google session policy affect that sign-in?**
It does if the organization enforces a Google Cloud session length of a few hours or less, set in the Google Admin console under **Security > Google Cloud session control**. The refresh token the app stores falls under that policy, so users must sign in again whenever it expires. Either mark the OAuth client as a trusted app exempt from reauthentication, or use a service-account key, Workforce Identity sign-in or the gateway provider.

**Why might the app refuse a credentials file?**
Three fields in the file can lead to a refusal: a `token_url` outside Google's own services, a `service_account_impersonation_url` outside Google's own services, or a `universe_domain` other than `googleapis.com`.